Enterprise security, granular permissions, and complete audit trails are the three features that one Claude marketplace listing cites under the phrase "trusted boundaries". The product in question lets Claude read, write, and act on 350+ enterprise data sources, according to the same page. That product is CData Connect AI, whose listing presents the three features as the way those boundaries are ensured.